`starting_at`, `ending_at` and `group_by` define a monthly breakdown in the Usage and Cost Analytics API. With the values in this Python SDK call, the report returns November 2026 cost split by claude.ai project and by the value of the `cost_code` project tag, a label set on projects.

```python
client = anthropic.Anthropic()

rows = client.beta.organization.analytics.cost.list(
    starting_at="2026-11-01T00:00:00Z",
    ending_at="2026-12-01T00:00:00Z",
    group_by=["claude_project_id", "tags.claude_project[cost_code]"],
    limit=1000,
)
```

Both dates must change to report on another month. The breakdown is in beta and works only for Claude Enterprise organizations.